**Questions and answers: Claude 1 and Claude Instant model IDs on the Claude API**

*Can I still send requests to `claude-instant-1.2`?*

No. It was retired on November 6, 2024. A retired model is no longer available for use, and requests to it fail. On the Claude API, the Messages API answers such a request with a 404 `not_found_error`.

*Would an older or newer Instant release work instead?*

None of the three does. `claude-instant-1.0`, `claude-instant-1.1` and `claude-instant-1.2` shared the November 6, 2024 retirement date.

*Did the Claude 1 models last longer than the Instant models?*

They retired on the same day. November 6, 2024 was also the retirement date for `claude-1.0`, `claude-1.1`, `claude-1.2` and `claude-1.3`.

*When were developers told?*

Anthropic notified developers using Claude 1 and Claude Instant models on September 4, 2024. One announcement covered both families, roughly two months before the retirement.

*Which model replaces them?*

`claude-haiku-4-5-20251001` is the recommended replacement for all seven IDs. The four Claude 1 models point to it, and so do the three Claude Instant models, so the minor version in the old ID does not change the answer.

*My code uses `claude-2.1`. Does the same advice apply?*

It does not. Claude 2 and Claude 2.1 belong to a later announcement, made on January 21, 2025. `claude-2.0` and `claude-2.1` were retired on July 21, 2025, and their recommended replacement is `claude-opus-4-8`.

*Where do these dates apply?*

They apply to Anthropic-operated platforms, which include the Claude API. Partner-operated platforms, namely Amazon Bedrock and Claude Models on Google Cloud (Google managed), set their own retirement schedules.